**Overview and Usage tabs for a Claude directory server**

Overview and Usage are tabs in the developer portal that report on an MCP server once it has been published in the Claude directory. Between them they show a health badge, topline usage numbers, a breakdown of errors, and usage split by product and by tool. These metrics are in beta, are computed daily and can lag by up to 24 hours.